A stale `version`, meaning a number that no longer equals the agent's current version, always fails an agent update in Claude Managed Agents (beta) with a 409 error. The content of the request makes no difference: the 409 is returned even if each field sent is identical to what the agent already stores. Recovery has two steps, which are to read the agent again and then retry the update.